An allow rule such as `python:*` grants arbitrary code execution, so honoring it would let commands bypass a safety classifier altogether. For that reason Claude Code temporarily sets such broad rules aside, without editing the settings files that contain them, and restores their effect as soon as the user changes modes. All other permission rules continue to fire ahead of the classifier. This is how rules are handled while Claude Code is in auto mode.